The Scribe Transcription Pipeline is a use case in `zoom-general`, the cross-product reference skill of the partner-built Zoom plugin in Anthropic's knowledge-work-plugins repository. It transcribes uploaded files or S3 archives with Zoom AI Services Scribe, using either fast mode or batch jobs. The `scribe` skill is the one it requires, while `zoom-rest-api` and `zoom-webhooks` are each listed as optional additions.